Collecting uploads into Dropbox, such as invoices sent in by vendors, is the job of a Dropbox file request. Claude is able to set up new file requests and to look over them once a user has connected their account. That capability is one of the key features named for the Dropbox plugin for Claude in the Claude plugin marketplace.